**Briefing: the SAPUI5 MCP Server plugin in the Claude marketplace**

SAPUI5 MCP Server is a plugin listed in the Claude marketplace at claude.com/marketplace/plugins/sapui5-mcp-server, where it carries an "Add to Claude" link. The listing describes it as an "MCP server for SAPUI5/OpenUI5 development", so it covers work in both SAPUI5 and OpenUI5. It names three kinds of use: creating and validating apps, accessing API docs, and getting development guidelines.

The server provides its functions as ten named tools. Each name begins with one of three verbs, which gives a simple way to remember the set.

Six tools begin with `get_`:

- `get_guidelines`
- `get_api_reference`
- `get_project_info`
- `get_version_info`
- `get_integration_cards_guidelines`
- `get_typescript_conversion_guidelines`

Two tools begin with `create_`:

- `create_ui5_app`
- `create_integration_card`

The remaining two begin with `run_`:

- `run_ui5_linter`
- `run_manifest_validation`

Three of the ten names end in `guidelines`: the general `get_guidelines`, the one for integration cards, and the one for TypeScript conversion. Integration cards appear in two names, once in a guidelines tool (`get_integration_cards_guidelines`, with "cards" in the plural) and once in a creation tool (`create_integration_card`, with "card" in the singular). The string `ui5` occurs in two names as well, `create_ui5_app` and `run_ui5_linter`.